An identity administrator at a logistics firm runs the Claude apps gateway and signs developers in through Microsoft Entra ID. She wants each person recognized by their Entra `oid` value, but the gateway has been identifying people by the `sub` claim in the id_token, the sign-in token issued by the identity provider.

Claude Code 2.1.312 added a setting for this case. The Claude apps gateway now accepts `oidc.user_id_claim`, which names the id_token claim used to identify people. It exists so that a claim other than `sub` can serve that role, and Anthropic's changelog gives Microsoft Entra ID's `oid` as the example. She points `oidc.user_id_claim` at `oid`, and the gateway identifies her users by that claim.